**Q: Has any named company reported adopting Claude's Microsoft 365 add-ins?**

ServiceNow is named in a customer quote in Anthropic's Claude for Microsoft 365 announcement. The quote reads: “Claude for M365 is being rapidly adopted by ServiceNow. Claude does the work in Excel itself, instead of asking us to move content between tools, driving step change in productivity.” M365 is shorthand for Microsoft 365. The benefit the customer singled out was that the work happens inside Excel, with no request to move content from one tool to another. The productivity claim is the customer's own description, and the quote attaches no figure to it.